Before work starts on deploying a Zoom app across a company, it should be clear whether the app is internal, meaning it serves a single account, or a public Marketplace app. It should also be known which arrangement the customer is after: an admin pre-approves and users install, the app is installed at account level, or only specific users or groups may install it. Both questions come from the "What To Clarify Upfront" list in the enterprise app deployment guide of the Zoom plugin for Claude (`partner-built/zoom-plugin` in anthropics/knowledge-work-plugins).